Ravi supports an insurance claims app hosted on Azure, where Claude is provided through Microsoft Foundry. He wants to retrieve a stored file's contents and has been adapting a command that sends `Authorization: Bearer`, unsure whether it fits his setup.

On Microsoft Foundry, the Download File endpoint of the beta Files API is called on the resource's own hostname, with `/anthropic` before the file path, and the key travels in an `api-key` header:

```bash
curl https://$ANTHROPIC_FOUNDRY_RESOURCE.services.ai.azure.com/anthropic/v1/files/$FILE_ID/content \
    -H 'anthropic-version: 2026-10-21' \
    -H "api-key: $ANTHROPIC_FOUNDRY_API_KEY"
```

Ravi sets `ANTHROPIC_FOUNDRY_RESOURCE` to the Foundry resource that forms the first part of the hostname, `ANTHROPIC_FOUNDRY_API_KEY` to its key, and `FILE_ID` to the ID of the file. The request is a GET, and it sends `anthropic-version: 2026-10-21` alongside the key.